An underwriter worries that an AI agent might mix up two similarly named companies, or miss that one owns the other. Dun & Bradstreet frames the problem this way: "Enterprise AI only works when it can verify who it is acting on."

Its answer is the Commercial Graph and the D-U-N-S® Number, which Dun & Bradstreet calls the global standard for business identity and relationships. In a statement on Anthropic's Claude for financial services page, the company said that bringing these into environments like Claude ensures AI systems and agents operate on verifiable data, understand real-world connections, and deliver the deterministic, auditable outcomes required in financial workflows. Dun & Bradstreet added that its own team members use Claude in their workflows. These are the company's claims about its data.